**`ant beta:sessions:events stream`**

`ant beta:sessions:events stream` is the `ant` CLI command that shows a Claude Managed Agents session's events live in the shell. A session produces an event stream as its agent works, and this command follows it. The `--session-id` flag takes the ID of the session to watch, here stored in `$SID`, and `--format yaml` selects YAML output:

```sh
ant beta:sessions:events stream --session-id "$SID" --format yaml
```